**Troubleshooting connector behavior in Slack channels (Claude Tag)**

Two terms appear below. *Personal connectors* are tools on your own claude.ai account. *Claude Tag connectors* are ones an admin attached to the Slack channel.

**Claude summarized a document that I can't open myself.**
This is expected when a Claude Tag connector in the channel can open the document. That connector uses the account an admin set up for Claude in the service, so Claude can read and summarize the document in that channel at your request even though your own account lacks access.

**A routine in the channel can't see my calendar, although I connected it on claude.ai.**
Routines, along with any other work that Claude starts on its own in a channel, run with the channel's own access. They never use your personal connectors, which serve only requests you make yourself.

**I chose Don't allow, but Claude prompted me again later.**
**Don't allow** declines a single request, and Claude doesn't use your connectors for that one. A later request can show the prompt again.

**Claude no longer prompts me, and I want a different setting.**
A saved answer lets Claude start a task you @-mention it for without the prompt. To change the answer, open the Claude app in Slack and go to its **Home** tab, where the options are **Auto mode**, **Ask every time** and **Allow with review**. Select **Ask every time** to return to the setting that applies before any choice is saved, or **Allow with review** to approve every result before it posts.